**`Ctrl+A` and `Ctrl+E` in the Claude Code prompt**

`Ctrl+A` and `Ctrl+E` are the two line-jump shortcuts in the interactive prompt of Claude Code. `Ctrl+A` moves the cursor to the start of the current line, and `Ctrl+E` moves it to the end of the current line. When the prompt holds multiline input, both keys act on the current logical line: `Ctrl+A` goes to its start and `Ctrl+E` goes to its end. Keyboard shortcuts in Claude Code may vary by platform and terminal.